When an Anthropic SDK's types do not recognize the parameter for listing a Claude Managed Agents (beta) session's files, the installed version may be too old. Python projects need `anthropic` >= 0.92.0, while TypeScript projects need `@anthropic-ai/sdk` >= 0.88.0. Earlier versions have no typing for `scope_id`, the Files API filter that takes a session ID, so upgrading to those versions is the requirement for using it.